**Artifacts in Claude**

Artifacts are the Claude feature used to create work and share it. Designs, decks, and documents are the kinds of work that can be made as artifacts. On Team and Enterprise plans there is a condition: the admin controls whether designs, decks, and documents are available. The Claude 101 course on Claude Academy covers creating and sharing artifacts as one of its learning goals.